The agent's `id` and the `environment_id` are the two values that a session needs, so output both from a configuration that uses the Anthropic Terraform provider. Three further values are optional: the agent's `version`, the `vault_ids`, and `resources`, which names any memory stores to mount. Output those too if the session uses them.